**Covering every developer when Claude Code providers are mixed**

Suppose part of an organization uses Claude Code with claude.ai accounts while another part connects through Amazon Bedrock. Both groups need to receive managed policy, and the recommended setup combines two mechanisms. The Bedrock developers, like any non-claude.ai users, are covered by a fallback: a `managed-settings.json` file on disk, a macOS plist, or a Windows registry policy. The claude.ai users are covered by server-managed settings.